**Q: GTK app, Zoom Video SDK on Linux. I just update my widgets directly inside `onRawDataFrameReceived`, right?**

No, the Zoom plugin's guide to the Video SDK for Linux (a partner-built plugin in anthropics/knowledge-work-plugins) does it differently. Its GTK pattern relies on the GLib main loop for thread safety. Your `IZoomVideoSDKRawDataPipeDelegate`, the object that receives raw video frames, calls `g_idle_add` inside the callback to marshal the `YUVRawDataI420*` frame to the main thread. The GTK UI is updated in that idle function, which returns `G_SOURCE_REMOVE`.

```cpp
class GtkVideoRenderer : public IZoomVideoSDKRawDataPipeDelegate {
    void onRawDataFrameReceived(YUVRawDataI420* data) override {
        // Marshal to main thread
        g_idle_add([](gpointer user_data) {
            YUVRawDataI420* data = (YUVRawDataI420*)user_data;
            // Update GTK UI safely
            return G_SOURCE_REMOVE;
        }, data);
    }
};
```